`govtribe-pricing-data` is a skill in the GovTribe plugin for Claude that deals with pricing in GovCon, short for government contracting. It is meant for a user who needs labor rates, line items, staffing, pricing models or price-to-win evidence. Its description in the Claude marketplace marks the boundary of the skill with this sentence: "Do not use for broad market research or proposal drafting."